A team improving a Claude-based code review assistant runs its prompt experiments overnight on a CI runner. One morning the job shows green, but the runner has been torn down, and with it every transcript, patch and score from six rounds.

Their process is the eval loop of `/claude-api hillclimb`: apply a change, run the full eval, record the outcome, repeat. Each round writes into its own `vN/` directory, which holds the per-case `results.jsonl`, the aggregate `summary.json`, the transcripts under `traces/` and the diff in `change.patch`. When the session or machine is ephemeral, as a CI runner or a remote session is, each round's `vN/` directory should also be copied to storage that survives it. The copy is an addition to the normal on-disk record and is made for every round. For this team, that means `v3/` gets copied out as part of recording round three.